The reporting and handoffs starter instruction in Anthropic's Claude Tag guide for startups is a Slack message that sets rules for recurring reports. Claude is told to draft each report from the team's threads, docs and data, link its sources, and lead with what changed and what needs a decision. It should separate verified from assumed and flag anything missing instead of filling the gap. The draft goes in its own thread for an owner to edit, and nothing goes out until a person approves it. If a report keeps getting the same edits, Claude should suggest updating the instructions.